**What the Zoom plugin's Whiteboard reference is for**

The Whiteboard reference in the rest-api skill of the Zoom plugin for Claude is intended for endpoint discovery and inventory. It warns that Zoom Whiteboard API scope names are defined per operation and frequently use granular names, so a developer should check the API Hub operation page for the exact scopes before implementation. The reference also sets apart the skill's `../examples/` folder, which serves orchestration patterns and should not be treated as the canonical source of path names.